# Reply to a finance colleague: can we book the savings from newer Claude models?

You asked whether each move to a newer Claude model can go into the budget as a cut. Often it can, but the size has to come from our own tests.

Start with the large numbers. On Anthropic's SWE-bench Pro subset, a coding benchmark where tests check an agent's result, Claude Sonnet 5.5 cost 87% less per solved task than Claude Sonnet 5, and Claude Opus 5.5 cost 78% less than Claude Opus 5, all at default effort. Price changes explain only part of that: at the older models' prices the savings are still 85% and about 69%. For broader work the published figures are smaller, 40% on typical workloads for the Opus upgrade and up to 30% for most work for the Sonnet upgrade.

The small-model result is also strong. On a Claude Managed Agents task set, Claude Haiku 4.5 as served passed 62% of attempts at $0.041 USD in token cost per attempt. Claude Haiku 5.5 at `medium` effort passed 93% at about $0.010 USD, roughly 84% less per passed attempt. That rests on one run per model.

Now the exceptions. On SWE-bench Pro problems, two upgrades solved more tasks but cost more per solved task: Claude Opus 5 over Claude Opus 4.8, and Claude Fable 5.2 at `high` effort over Claude Fable 5.1. On a research benchmark the direction reversed: Claude Fable 5.2 cost less per task than Claude Fable 5.1 at each effort level and scored lower. No upgrade within a family solved fewer tasks on the coding benchmarks Anthropic measured, but that finding is limited to coding.

My proposal is to book nothing until we have cost per completed task for both models on our traffic.